**TestDino quick start**

The TestDino quick start connects an AI agent to TestDino's hosted remote MCP server, the service through which agents reach a team's TestDino test data. The user adds this entry to the agent's MCP config:

```json
{
  "mcpServers": {
    "testdino": {
      "url": "https://mcp.testdino.com"
    }
  }
}
```

Two steps follow the config change: reload the client, then start a new chat.